Kenji, who coordinates volunteers for a food bank, added the sample messaging tool from Anthropic's agent-sdk-workshop and asked his agent to notify the drivers' channel. The tool returned a result, yet nothing appeared in Slack.

That outcome is by design. The workshop's example `send_slack_message` tool, written in Python with the Agent SDK's `@tool` decorator, is mocked. It reads the `channel` and `message` inputs and returns text describing what it would have done:

```python
# For the workshop: mock it. In production: call the Slack API here.
return _text_result(
    f"[MOCK] Would have posted to #{channel}:\n{message}"
)
```

The `[MOCK]` prefix signals that no message was sent. For production use, Kenji has to put a call to the Slack API in the function body at the commented spot. The function still needs to return its text through `_text_result`, the workshop's helper for the required return shape.